**A server-side call that runs on the following request**

Sometimes Claude asks for a server tool or an MCP connector tool and the response ends before that call has produced anything. The work isn't lost: the Messages API executes it when your next request arrives. To spot this case, take each `server_tool_use` or `mcp_tool_use` block and look for a later block in the same response whose `tool_use_id` equals its `id`. No match means the call is unfinished. An async tools loop, which delivers slow custom tool results late, then branches on `stop_reason`, because `pause_turn`, `tool_use` and other values each need different handling.